# Briefing: what the practice profile does in ip-clause-review

**Subject.** The `ip-clause-review` skill, from the ip-legal plugin in Anthropic's anthropics/claude-for-legal repository, measures an agreement's IP clauses against a practice profile. The profile lives at `~/.claude/plugins/config/claude-for-legal/ip-legal/CLAUDE.md`. Against it, the skill flags assignment gaps, ambiguous ownership, license-scope issues and problems with IP warranties and indemnities, then writes a memo of per-clause findings ordered by risk, suggesting redline language where that is appropriate.

**A hard precondition.** Claude is instructed to read the profile before it reads the agreement. A missing profile stops the review, and so do leftover placeholders, for which the skill scripts this prompt: "Run `/ip-legal:cold-start-interview` first — I need to learn your practice profile before I can review IP clauses against it."

**What the review takes from it.**

- *The jurisdiction footprint.* It affects whether moral rights waivers are enforceable, whether work-for-hire applies, whether implied assignment fills a gap, and how broad license grants can be.
- *Approvals.* The profile says who approves deviations and at what severity.
- *The work-product header,* which is prepended to outputs.

**Matter settings.** The same file holds a `## Matter workspaces` setting. When `Enabled` is `✗`, the default for in-house users, practice-level context applies and the matter machinery stays invisible. When it is enabled but no matter is active, the user is asked to run `/ip-legal:matter-workspace switch <slug>` or reply `practice-level`. An active matter contributes its `matter.md`, which carries matter-specific context and overrides, and outputs go to `~/.claude/plugins/config/claude-for-legal/ip-legal/matters/<matter-slug>/`. Other matters' files are off limits unless `Cross-matter context` is `on`.